**`tool_use_input_max_bytes` and `tool_result_max_bytes`** are query parameters of the Claude Compliance API's local session messages endpoint. The first caps each tool-use input, and the second caps each text item inside a tool result. Both default to 10000 bytes and cut on a code-point boundary. A value of `-1` requests the server maximum, approximately 1 MiB, and values above that maximum are clamped to it. `0` is not a valid value.

```
GET /v1/compliance/apps/sessions/local/{local_session_id}/messages?tool_use_input_max_bytes=-1&tool_result_max_bytes=-1
```